# How to choose the base for a Claude Code ultrareview branch review

Ultrareview is Claude Code's cloud-based, multi-agent code review, currently a research preview. A branch review compares your current branch with a base, and the argument to `/code-review ultra` selects that base.

**1. Pick the base.** With no argument, in any git repository, the base is the default branch, and the diff includes your staged and uncommitted changes:

```text
/code-review ultra
```

To compare against another branch, name it. This reviews the current branch against `develop`:

```text
/code-review ultra develop
```

Your local clone doesn't have to contain that branch, since Claude Code fetches it from `origin`. A mistyped name produces an error that suggests the closest branch name.

You can also pass a commit id or a tag. The review then covers what changed on your branch since that commit.

**2. Know what gets uploaded.** For a branch review, Claude Code bundles the repository state and sends it to a cloud sandbox. The upload follows the rules for uploading a local repository to a cloud session. Those rules cover size limits, checkout requirements, and what happens to uncommitted changes in files named like credentials or keys, for example `.env` and `*.tfvars` files.

**3. Read the confirmation dialog.** In an interactive terminal session, Claude Code asks before it launches. The dialog shows the scope, including the file and line count for a branch review, plus your remaining free runs or the estimated cost.

**4. Keep working.** After you confirm, the review carries on in the background, and you can go on using the session.